**When a tunnel verification request fails on Kubernetes**

Suppose a developer installs an MCP tunnel for Claude Platform (research preview) with the Anthropic Helm chart, then calls `https://<route>.<your-tunnel-domain>/<path>` from a Messages API request or Managed Agent session, and the test fails. The next step is to read the pod logs in the `mcp-tunnel` namespace. Look at both containers of `deploy/mcp-tunnel`: the proxy, whose container name is `mcp-proxy`, and the one named `cloudflared`.

```bash
# proxy container
kubectl -n mcp-tunnel logs deploy/mcp-tunnel -c mcp-proxy
# cloudflared container
kubectl -n mcp-tunnel logs deploy/mcp-tunnel -c cloudflared
```